**Q: Dependabot wants to upgrade our Anthropic SDK. We only use the `beta` telemetry destination methods, so is it a safe merge?**

Not without checking how you read the responses. In upgraded versions of the SDK and the CLI, the telemetry destination methods under `beta` still exist, but they stop sending the `anthropic-beta: telemetry-destinations-2026-08-11` header. They therefore return only the new field names. Code that reads `delivery_health.last_error_at` needs `delivery_health.traces.last_error_at`, and code that reads `id` from a delete response needs `telemetry_destination_id`.

The intended migration is to upgrade and move the calls out of `beta`. In the Python SDK, for example, creating a destination uses `client.organization.telemetry_destinations.create`.